Compaction on demand summarizes a Claude conversation when a request asks for it. On Amazon Bedrock's `bedrock-runtime` endpoint it is in beta, works only on supported models, and is called through the InvokeModel API, not the Converse API. This Python request sends the `compact-2026-09-04` beta. For models numbered 4.6 or lower, install the SDK with `pip install -U "anthropic[bedrock]<2"`.

```python
from anthropic import AnthropicBedrock

client = AnthropicBedrock(aws_region="us-west-2")

response = client.beta.messages.create(
    model="global.anthropic.claude-opus-4-6-v1",
    max_tokens=16000,
    betas=["compact-2026-09-04"],
    messages=[
        {"role": "user", "content": "List the rooms in a small library."},
        {"role": "assistant", "content": "Lobby, stacks, and reading room."},
        {"role": "user", "content": "Now suggest signs for the lobby."},
    ],
    compaction={"type": "summarize"},
)
print(f"Stop reason: {response.stop_reason}")
```